`created_at` and `updated_at` are the two timestamp fields in the Claude API's Get Compliance Group response (`GET /v1/compliance/groups/{group_id}`). `created_at` gives the time the group was created, and `updated_at` gives the time it was last updated. Each is a date-time string in RFC 3339 format, and each can be null instead.

```json
"created_at": "2025-03-12T18:22:41.123456Z",
"updated_at": "2025-03-14T09:05:17.456789Z"
```